**Building a queue of requests for a higher spending cap**

People at Arjun's game studio keep asking for more room to spend, and he loses track of who asked for what. He wants a small internal page with a list of the asks and a detail view for each.

The Anthropic TypeScript SDK exposes these as spend limit increase requests. `client.organization.spendLimits.increaseRequests.list({ ...params })` sends GET /v1/organizations/spend_limit_increase_requests and returns `SpendLimitIncreaseRequestsPageCursor`, which fills the list view. For the detail view, `client.organization.spendLimits.increaseRequests.retrieve(spendLimitIncreaseRequestID)` sends GET /v1/organizations/spend_limit_increase_requests/{spend_limit_increase_request_id} and returns a single `SpendLimitIncreaseRequest`. `retrieve` takes the request's ID alone, with no params object.

```ts
// client is the Anthropic SDK client; params holds the list parameters
const queue = await client.organization.spendLimits.increaseRequests.list({ ...params });
const one = await client.organization.spendLimits.increaseRequests.retrieve(spendLimitIncreaseRequestID);
```